The mcp-integration skill in plugin-dev recommends that a Claude Code plugin's commands pre-allow specific Model Context Protocol (MCP) tools, and it warns against pre-allowing all tools with wildcards. Pre-allowing is done with `allowed-tools`, where each needed tool is written out by its full name. The skill marks this form as correct:

```markdown
allowed-tools: [
  "mcp__plugin_api_server__read_data",
  "mcp__plugin_api_server__create_item"
]
```